The monthly recap in the Claude apps, shown on the Reflect page for Free, Pro, Max and Ultra accounts with memory on, summarizes how you have been using Claude. It is designed to leave out three kinds of chats: incognito chats, conversations that use a health integration such as Apple Health or Health Connect, and conversations that used your linked accounts in Personal Finance. For the Personal Finance conversations, the titles are left out as well. Claude still records the time you have it open during conversations and sessions that the recap omits.